Before touching real auction listings, the developer of a stamp-collecting catalog wants a tiny test fixture for a parser that handles extracted values with supporting passages.

A small example of citations in the Claude Messages API serves well. The plain text document "The grass is green. The sky is blue." is titled "My Document", and `claude-opus-5-6` is prompted for `grass_color` and `sky_color` as cited "field: value" lines. The example response has four text blocks:

```json
{
  "content": [
    { "type": "text", "text": "grass_color: " },
    {
      "type": "text",
      "text": "green",
      "citations": [
        {
          "type": "char_location",
          "cited_text": "The grass is green. ",
          "document_index": 0,
          "document_title": "My Document",
          "start_char_index": 0,
          "end_char_index": 20
        }
      ]
    },
    { "type": "text", "text": "\nsky_color: " },
    {
      "type": "text",
      "text": "blue",
      "citations": [
        {
          "type": "char_location",
          "cited_text": "The sky is blue.",
          "document_index": 0,
          "document_title": "My Document",
          "start_char_index": 20,
          "end_char_index": 36
        }
      ]
    }
  ]
}
```

The two label blocks carry no citations, and the second label starts with a newline. Each value block has one `char_location` citation, spanning characters 0 to 20 and 20 to 36.